**Why a session is missing from Claude's results**

When Claude fails to find a past conversation in Claude Desktop on third-party (3P), the place where the user asked may be the reason. A request made inside a project covers that project's chats and tasks alone, and one made outside any project covers only sessions that belong to no project. Scheduled runs, project chats, and the threads of project chats never turn up, and Claude can't start a lookup from within them. These limits belong to the search of other chats and tasks.